With Workforce Identity sign-in in Claude Desktop on 3P, billing and quota for the GCP STS exchange go by default to the Vertex project set in `inferenceVertexProjectId`. To use another GCP project for them, an administrator names it in `inferenceVertexWorkforceUserProject` ("Workforce Identity billing project"). This string key has existed since 1.10628.0, and a bootstrap-delivered value for it can require the user's approval before it applies.